**I expected a verify method returning true or false for Claude Managed Agents webhooks in Java, but can't spot one. How do I learn that a delivery failed the check?**

The signal is an exception, not a boolean. In the Anthropic Java SDK, `client.beta().webhooks().unwrap(...)` (beta) does authentication and parsing in one call. It validates the signature and the timestamp, and when those pass it returns the parsed event. Otherwise it throws `AnthropicWebhookException`.

```java
try {
    var webhookEvent = client.beta().webhooks().unwrap(UnwrapWebhookParams.builder()
        .body(rawBody) // the request body as received
        .headers(Headers.builder().putAll(requestHeaders).build())
        .build());
    // verified and parsed
} catch (AnthropicWebhookException e) {
    // not verified
}
```

Whenever `unwrap` returns normally, you already hold the event object, so no separate parsing step follows.